A junior engineer at a design agency is setting up a Zoom app that will post project reminders as an automated sender. He wants to know which permission the app needs and how it gets added.

The team-chat skill of the partner-built Zoom plugin, in Anthropic's knowledge-work-plugins GitHub repository, gives the typical "scope" for Zoom's bot-level Chatbot API:

```
imchat:bot
```

A scope is a permission. The skill puts the word in quotation marks in this case and notes that `imchat:bot` is added by enabling the Chatbot feature on the app. The engineer's step is therefore to turn on the Chatbot feature for his Zoom app. The same API uses client credentials for authentication and typically sends bot messages with `POST /v2/im/chat/messages`.